The "plan first" instruction in Claude Managed Agents (beta) asks an agent with dynamic workflows to preview a workflow run, its background program of many agents, before launching it:

```text
Before you start a run, describe its phases and how many agents each one runs. Then wait for my go-ahead.
```

This is prompt guidance only. The platform has no approval step ahead of a run's start, so nothing enforces the wait. Dynamic workflows need the `multiagent_20261001` type, which is unavailable on Amazon Bedrock.